A Python script can call the Claude API from GitHub Actions without any credential in its code. The job supplies the Workload Identity Federation variables `ANTHROPIC_FEDERATION_RULE_ID`, `ANTHROPIC_ORGANIZATION_ID`, `ANTHROPIC_SERVICE_ACCOUNT_ID`, `ANTHROPIC_WORKSPACE_ID` and `ANTHROPIC_IDENTITY_TOKEN_FILE`, writes GitHub's OIDC token to that file, and installs the SDK with `pip install anthropic`. Those settings are read from the environment by the bare constructor `anthropic.Anthropic()`, as in this request to `claude-opus-5-6`:

```python
import anthropic

client = anthropic.Anthropic()
message = client.messages.create(model="claude-opus-5-6", max_tokens=1024, messages=[{"role": "user", "content": "Hello, Claude"}])
```